**The required time value when creating a HubSpot engagement**

Creating a call, email, meeting, note or task record through the HubSpot CRM API requires a time value in the request's `properties`. Two formats are accepted for it: an ISO-8601 string or a count of milliseconds since the epoch. The property that carries this value is `hs_timestamp`, which the `hubspot` plugin's endpoint reference in anthropics/claude-tag-plugins marks as required for creating any of these engagement records.

```
POST /crm/v3/objects/tasks
{"properties": {"hs_task_subject": "Follow up", "hs_timestamp": 1736935200000}}
```